A key policy that lists workspaces needs an edit before its key can be attached to another workspace under customer-managed encryption keys (CMEK) on Claude Platform on AWS. The order is:

1. Create the workspace without the key if it doesn't exist yet, since its compartment ID and ARN are assigned at creation.
2. Add it to every list the policy has: the compartment ID in the `StringEquals` entry, and the ARN in each `aws:SourceArn` array.
3. Attach the key to the workspace.